The Melio plugin for Claude answers plain-language questions about a business's bills and payments once a Melio account is connected. A user can see which bills are coming due, what has been paid and to whom, and which payments are waiting for approval. Melio is a bill-payment service for U.S. small businesses and accounting firms, and the plugin is listed on the Claude marketplace.